A wedding photographer named Idris has found an address for a venue manager on an old business card. He would like to know whether it still works, but he doesn't want a stray test message landing in her inbox before he has written his proper introduction.

The MailProbe plugin in the Claude marketplace fits his wish, going by what its listing claims. MailProbe verifies email addresses in real time, and the listing states: "Nothing is sent to the address." By that account, the venue manager would receive no message as a result of the check. The same listing says where the service is located: "Hosted in the EU." Both statements are the listing's own description of MailProbe. Idris can add the plugin with the "Add to Claude" button on its marketplace page and have the address verified before he writes.